**Q: On the Claude Academy use cases page, where are the Chrome examples? I assumed they'd be filed under Claude.ai.**

They have a different home. The use cases page at academy.claude.com/use-cases sorts its examples under three headings: Claude.ai, Claude Cowork, and "More ways to use Claude." The Claude in Chrome use cases appear under that third heading, "More ways to use Claude." There you will find "Clean up promotional emails," "Compare products across sites," "Log sales calls to your CRM," "Organize files in Google Drive," "Prepare and plan from your calendar," and "Pull metrics from analytics dashboards," each labeled Claude in Chrome with a time of 10 or 15 minutes.